**Migration memo: taking effort settings from the Claude API to Google Cloud**

Our services call Claude through the Claude API and set effort, the parameter that trades response thoroughness against token use. We plan to move them to Google Cloud, and three points shape the plan.

*Models.* On the Messages API, where effort is `output_config.effort`, both Google offerings carry the same 18 models. Claude Models on Google Cloud (Anthropic managed) and Claude Models on Google Cloud (Google managed) each list Claude Fable 5.2, 5.1 and 5; Claude Mythos 5.2, 5.1 and 5; Claude Opus 5.6, 5.5, 5, 4.8, 4.7, 4.6 and 4.5; Claude Sonnet 5.6, 5.5, 5 and 4.6; and Claude Haiku 5.5. Microsoft Foundry (hosted on Anthropic) has this list too. Claude Opus 4.5 is deprecated on Anthropic-operated platforms, and partner-operated platforms set their own retirement schedules.

*The one gap.* The Claude API supports effort on 19 models, and the extra one is Claude Mythos Preview. No Google Cloud effort list includes it, and neither do the lists for Amazon Bedrock, Amazon Bedrock (bedrock-runtime), Claude Platform on AWS or Microsoft Foundry. Our Claude Mythos Preview job either stays on the Claude API or changes model.

*Agents.* Managed Agents takes `effort` on the agent's model object or in a session's model override. Only the Anthropic managed offering lists effort for Managed Agents, and it does so for the same 18 models. The Google managed offering lists effort for the Messages API and nothing else, so our agent workloads go to the Anthropic managed offering.

For the record on data handling, the applicable endpoint is `/v1/messages` with `effort`. That usage is eligible for zero data retention (ZDR), though restrictions apply to Covered Models.